**Q: Found `schema_compilation_rate_limit_exceeded` in our Claude Sonnet 5.6 logs. Does it mean my JSON schema is invalid?**

No, the code is about time used, not schema validity. On Claude Sonnet 5.6 and Claude Opus 5.6, an organization has a share of time for compiling JSON output schemas, and this error code says that your organization has used its share up. The Claude API reports it as a 429; on Amazon Bedrock and Vertex AI the condition is a 529.

There are two remedies: retry later, or send fewer different schemas. On Bedrock and Vertex AI, with HIPAA readiness, or with a customer-managed encryption key, the limit is more likely even with one schema, so also send more slowly.